A developer may have an `az login`, a Microsoft Foundry key or a service principal in the shell, or, for Google Cloud, a `gcloud` login or key file. Whether Claude Code signs model requests with such personal credentials depends on its version. Earlier releases use them. Once Claude Code uses the organization's own sign-in to Google Cloud or Microsoft Foundry, they no longer sign model requests. That organization-level setup, made in the Enterprise Admin Console with Google, Workforce Identity or Entra ID, is called in-app sign-in.